Halfway through a long job, the script-drafting assistant for a museum audio guide seems stuck. A Go developer attaches a small debugging program to the running conversation and expects to scroll back through the past ten minutes of work. The program prints only activity from the moment it connected.

This is how the event stream in Claude Managed Agents works. A session is a run started from a stored agent, and its server-sent events (SSE) stream delivers only events that occur after the stream opens. Events from before that point are not delivered on it.

In the Anthropic Go SDK, the stream is opened under the `Beta` namespace:

```go
stream := client.Beta.Sessions.Events.StreamEvents(ctx, session.ID, anthropic.BetaSessionEventStreamParams{})
defer stream.Close()
```

The debugging program therefore shows the ten minutes only if its stream was already open when they began. To watch a request from its start, open the stream before sending the user message.